**How do I fetch only new Safety Cases instead of everything on each run?**

*I'm writing a scheduled job against Anthropic's Safety Cases API. What's the incremental pattern?*

Keep a timestamp watermark. The Safety Cases API, a beta part of the Compliance API, accepts an `updated_at[gte]` filter when listing cases. On the very first run, omit that filter. Record the largest `updated_at` among the Safety Cases you read, then pass that value as `updated_at[gte]` next time. The request returns Safety Cases that opened, closed, or got a Safety Notice (a message from Anthropic about cases or your organization) since that moment. Run the job regularly so that your team sees new Safety Cases early and can respond promptly; the response window is 7 calendar days.